**Q: What's the precedence rule for duplicate skill names? I'd like to shadow an attached skill with a repo version.**

Shadowing won't happen, because a shared name doesn't hide either skill. In Claude Managed Agents (beta), when a skill discovered in a mounted GitHub repository has the same name as one attached through the agent's `skills` array, both remain available. The agent receives each with its own path.

The same holds across repositories. If a session mounts two repositories and each defines a skill under the same name, the agent gets the pair, again with separate paths. When you want the agent to have only the repository version, leave the other out of the `skills` array (`Skills` in C# and Go).